Naming things has stalled Sofia, a developer at a climbing gym. She is building two interactive views for an AI chat, one for class bookings and one for route maps, and she needs an address for each page. She isn't sure whether to use a web address, or whether the address must mirror her folders.

In MCP Apps, interactive UIs built on the Model Context Protocol, the resource URI uses the `ui://` scheme. That scheme is what tells hosts the resource belongs to an MCP App. The path after it is arbitrary, so she can organize it in whatever way suits her app. An app that displays the server time might use:

```typescript
const resourceUri = "ui://get-time/mcp-app.html";
```

Sofia chooses `ui://bookings/mcp-app.html` and `ui://routes/mcp-app.html`. Each URI goes in its tool's `_meta.ui.resourceUri` field and is also passed to `registerAppResource` from `@modelcontextprotocol/ext-apps/server`.